Financial modeling covers many variables and scenarios, and a user can get other work done while it runs. In Claude, a second task can be started from the sidebar in the meantime. The signal that the modeling task needs attention is a change in the dot or icon shown next to it in the sidebar.